Compaction near 200K tokens on a provider that accepts larger requests can come from how Claude Desktop reads the model ID through an LLM gateway. Declaring the 1M context window is the remedy when the underlying model takes 1M-token requests. The early summarizing happens on IDs that the session doesn't recognize, and a typical example is a routing alias listed in `inferenceModels` without `behavesAs`.